**Is there a sample Claude Code plugin command that relies on a skill for its know-how?**

Yes. The command-development skill of the plugin-dev plugin, in the anthropics/claude-plugins-official repository, has an examples file named plugin-commands.md. Its seventh example, "Skill Integration", covers a command that draws on a plugin skill for specialized knowledge. The command file is `commands/document-api.md`, and it opens like this:

```markdown
---
description: Document API following plugin standards
argument-hint: [api-file]
---

API source code: @$1
```

The frontmatter describes the command as "Document API following plugin standards" and hints that the argument is an API file. In the body, `$1` is the first positional argument and `@` is the file-reference syntax, so `@$1` loads the API source that the user passes.